A food bank's coordinator has to look over 35 test messages for a Claude-powered volunteer-scheduling assistant, and the developer is unsure what form to send them in.

The `/claude-api build-eval` workflow ranks the options for reviewing an eval's inputs (the examples that the app gets run and graded on):

1. Whatever the reviewer already uses for prompts and transcripts comes first: an existing viewer, a notebook or a markdown convention. Matching that habit gets the inputs actually read.
2. Otherwise, a markdown file is the default.
3. When the cases are already in the eval's results row shape, running the workflow's report builder and handing over `report.html` is the alternative.

The developer starts by asking the coordinator how she reads assistant conversations today. She has no tool for it and the cases are still loose text, so markdown is the choice. A hand-written HTML page is avoided because input text is untrusted.